`events.list()` returns the full history of a Claude Managed Agents session, so the tool calls it yields after a reconnect include old ones. Sort them before acting. A call that already has a result must not be started. A call that your own record shows you started must not be started either. The calls left over are the ones to answer. Sessions that use async tools have their own reconnecting guidance, which applies in that case.